**Q: I just finished a first draft of the prompt for my Claude app. What do people normally do next?**

Developers at this point typically take one of three paths.

1. Test the prompt once and decide it is good enough. This carries a significant risk of breaking in production on unexpected inputs.
2. Test it a few times and tweak it for a corner case or two. This improves on the first path, but users will often still surprise you.
3. Run it through an evaluation pipeline, meaning automated testing that scores the prompt, and then iterate based on that objective data. It takes more work and cost upfront and gives much more confidence in the prompt's reliability.

The first two are common traps when the application is a serious one.